Inspect, Ramp's internal background agent, is accessed via the web, and a lot of people start it from Slack. During a conversation, someone mentions @Inspect and asks it to handle something, put up a PR (pull request) with a fix, or investigate. Ramp Staff Software Engineer Austin Ray said in Anthropic's "Office Hours with Boris Cherny" interview that this ended up being the main way adoption spread. People would hop into someone else's thread and tag @Inspect to help, and the colleague would see it and react with "oh, you can just do that?"